Fixed role names, such as `anthropic-efs-ingest`, mean an Enterprise Frontier Safeguards (beta) bucket on Amazon S3 can't receive Transcripts and Safety Cases. Trying again doesn't help, and you shouldn't use the setup file to update that bucket's setup. Change to a new bucket and select it under both **Sealed Safety Data storage** and **Safety Case and Transcript storage** before you save. On Claude Platform on AWS, ask your Anthropic account team before doing anything else.